`zoom_video_sdk_delegate_interface.h` is the header that the Zoom plugin's video-sdk/linux skill says to check on every upgrade of the Zoom Video SDK for Linux. The reason is that the `IZoomVideoSDKDelegate` interface, which application classes derive from to handle SDK events, is version sensitive. Between SDK versions new callbacks are added, old ones may be removed, and method signatures may change.